A school district's IT lead, Sota Davis, is happy for staff to @-mention Claude in most Slack channels. The social channels are another matter, since people keep pulling Claude into the birthday and lunch threads. He opens the Claude Tag admin pages on the district's Team plan, looking for an off toggle on each channel, and finds none.

That is how the Team plan's single switch works. **Respond in channels**, on the Claude Tag **Slack** page, turns Claude on or off across the channels of every connected workspace and offers no setting per channel. Turning it off would silence Claude in the channels the staff rely on too.

To keep Claude out of particular channels, Sota leaves the switch on and adds blocked channel patterns covering those channels.